**Console Settings > Billing and invoice details**

Console Settings > Billing is where an organization updates the billing details used on its Claude API invoices. The name, address, and tax information printed on an invoice are taken from those details as they stood when the invoice was issued. Updates apply to future invoices only, because an invoice that has already been issued can't be modified or corrected.